The Stop condition section is the last part of `preferences.example.md`, the template preferences file in the daily-brief quickstart in anthropics/claude-quickstarts. It tells the scheduled Claude Managed Agents agent, which posts a weekday brief to Slack, how long to carry on:

```markdown
## Stop condition

- Keep running until this line says `STOP`.
```

The agent reads the preferences file at the start of every run and cannot edit it.